**Getting a thread's questions on your phone**

Threads in a Claude Code project run in parallel and sometimes ask you a question. To have your phone tell you when that happens, open the Claude mobile app, go to **Settings > Notifications**, and switch on the setting named **Projects**. Each thread is a session Claude starts for a task you sent to the project conversation. The feature is a public beta for Pro, Max, Ultra, Team, and Enterprise plans, and an alert might not reach the phone while you have the project in use on your computer.